**Fields in the Claude Tag HubSpot connect form**

The connect form for the HubSpot connector in Claude Tag has two fields. "Claude's private app token" takes the token from the private app created in HubSpot. "Allowed websites" comes preset to `api.hubapi.com`. An admin reaches the form from Organization settings > Claude Tag > Claude's connectors by clicking **Add** and selecting **HubSpot**.